**Can I wait to process batch results that use Resumable Messages?**

*Our Message Batches end overnight and someone looks at them a few days later. We just turned on Resumable Messages for those requests. Does that schedule still work?*

It's risky now. With Resumable Messages in Claude's Message Batches API, a result of type `succeeded` can be a paused turn instead of a finished one. A paused turn comes with a resumption token, and that token can expire soon after the batch ends.

Change the workflow so the results are read promptly. Poll until the batch's `processing_status` is `ended`, go through the `succeeded` results, check each for a pause, and resume any paused turns right away instead of leaving them for a later review.